An engineer built bug-fixing tasks by taking real fixes out of a repository. Her agent scores suspiciously well, and she remembers that the original fix commits are still in the history it checks out.

The eval-audit-and-sweep skill's audit checklist, part of Anthropic's "Picking the Right Model" workshop, requires that ground truth, the expected answers, be out of reach of the model under test. It lists places to check: files in the agent's sandbox, a repo the agent has checked out, commit history left over from task construction, a grader prompt the agent can see, and the web when the agent has a web-search tool, unless finding it there is the point of the task. The checklist treats this as distinct from label leakage in the task text itself.